**A colleague told me there's a marketplace add-on that lets Claude look things up in Anthropic's usage dataset, and that it can only read, never change anything. Is that accurate?**

Yes, on both counts. The add-on is the Anthropic Economic Index plugin, listed in the Claude marketplace on claude.com, where an "Add to Claude" button adds it. Its purpose is to query the Anthropic Economic Index, a public dataset measured from Claude conversations, so that you can explore data on how the world uses Claude. The listing describes the plugin as read-only, which means it retrieves data from the index and does not write to it.